**`anthropic-version` and `anthropic-beta` on Get Bundle Target**

`anthropic-version` and `anthropic-beta` are the two optional headers listed for Get Bundle Target, a beta Claude Tag endpoint of the Claude API that retrieves one Bundle's attachment to a Slack channel or workspace. `anthropic-version` is a string, and `anthropic-beta` is an array of `AnthropicBeta` values. A sample curl request sets them this way:

```bash
-H 'anthropic-version: 2026-10-21' \
-H 'anthropic-beta: experimental-claude-tag-2026-10-21'
```